To connect an AI agent to the customer feedback held in Chattermill, the Claude marketplace lists a plugin built for that purpose. Its description opens with the words "Connect your AI agent to Chattermill customer feedback." The plugin carries the same name as the feedback product, Chattermill, and appears among the marketplace's plugins on claude.com.